**Managed Agents limits are not interchangeable**

Limits in Claude Managed Agents (beta), such as allowed hosts, domain lists, permission policies and the tool set, do not stand in for one another. Take an environment whose hosts are restricted: the agent can still use a credential on any host you allowed. What the key is permitted to do there is something you limit at the service that issued it.